`last_sync_read_sha`, on plugin marketplace objects in the Plugins API for Claude Enterprise organizations, is the commit read by the last synchronization attempt that reached the repository. It does not imply that the content was accepted; `sync_status`, the outcome of the most recent synchronization, is the field to consult for that. An attempt ending `failed_auth` or `failed_transient` leaves the value unchanged. It is null until an attempt first reads the repository, and null for marketplaces not synchronized from a repository.